**A single company message when the Code tab first opens**

A Claude Desktop user who starts the app and opens the Code tab may be shown a message from their organization. Desktop chooses one at random from those configured and displays it on that first opening after launch. This happens for local sessions on v5.1231.0 and newer, and the text is drawn from whichever managed source applies on that computer. Administrators supply the messages through the Claude Code setting `companyAnnouncements`.